The dashboard of a spreadsheet-cleanup service shows an odd pair of signals. An error arrived on an agent session's stream, but the status still reads `running`, and the progress spinner keeps turning.

This is expected behavior in Claude Managed Agents (beta, header `managed-agents-2026-04-01`) for sessions with async tools. Many errors stop the agent while leaving its scripts open. A session can stay `running` after a `session.error` event while those scripts remain open.

To end the scripts, interrupt the agent. The cleanup service's stream handler shouldn't assume that `session.error` has closed everything, nor read `running` as proof that the agent is still working. When the handler sees that event and wants the open scripts gone, it sends the interrupt.